Microsoft Foundry support in the Anthropic TypeScript SDK consists of one package and one client. The package is `@anthropic-ai/foundry-sdk`, added to a project with npm:

```bash
npm install @anthropic-ai/foundry-sdk
```

The client it provides is `AnthropicFoundry`, which a TypeScript application uses when its access to Claude runs through Foundry. The package name differs from that of the base library, `@anthropic-ai/sdk`, and it sits beside the SDK's separate packages for Amazon Bedrock, Claude Platform on AWS and Google Cloud.